Yuki maintains an internal finance assistant written with OpenAI's agent framework. Her manager has asked her to move it to Claude, and she needs to know what each building block turns into.

Recipe 04 of the Claude Agent SDK cookbook in anthropics/claude-cookbooks is titled "Migrating from the OpenAI Agents SDK". It ports an existing OpenAI Agents SDK application to the Claude Agent SDK, using one expense-approval agent as the example throughout while both SDKs run live.

The recipe maps each primitive to its Claude equivalent, specifically `@function_tool`, guardrails and `Runner.run`. Its single-agent port then covers custom tools, input/output guardrails, multi-turn sessions and durable resume. Yuki can open `04_migrating_from_openai_agents_sdk.ipynb` in the `claude_agent_sdk` folder and follow the mapping one primitive at a time, matching each against the pieces of her own assistant.